wander-notes is a component of the Wander.md plugin in the Claude marketplace. The plugin's listing says that it searches, reads, creates, edits and organizes Wander notes. It also keeps images and files in a vault, shows history and undoes changes, according to the same description. Two further actions carry a condition: wander-notes publishes or deletes a note when asked.